Two questions shape the digest that the Field monitor agent in Claude Managed Agents is told to write. The first is what each theme means in practice, so every cluster of related posts gets a paragraph of synthesis, its 2-3 strongest sources and a verdict on lab-only versus changing what builders do today, called the "so what" line. The second is who drove the most discussion, measured by citations, HN points and RT velocity. That separate list of people is the "who to follow" delta.